A legal-drafting tool adopted automatic retries of refused requests early, and now `"fallbacks": "default"` returns a 400 error. Its header is still `server-side-fallback-2026-06-01`, the older server-side fallback beta on the Claude API.

That version accepts lists of models but rejects `"default"`. It also returns 400 when a fallback model doesn't support the request's `thinking`, effort or task budget, unless you set the whole field on the entry. An entry's `output_config` replaces the entire object, and `null` counts as not set.

Switching to `server-side-fallback-2026-07-01` fixes the error, as it takes both `"default"` and lists. Review the entries while migrating, because `output_config` now combines with the request's field by field. Check the date in the header too: under any other `server-side-fallback` beta, `fallbacks` returns a 400 error.